Resending a Bundle's existing values unchanged can still earn a `400` from the Claude Tag API (beta, Claude Enterprise organizations only). It happens when the Bundle belongs to the organization's on-call setup, and when it has an attachment that the API doesn't support editing. Both kinds are changed in claude.ai, although the API can still delete the credentials of a Bundle with an unsupported attachment. The two codes, in that order, are `bundle_on_call` and `bundle_attachment_not_supported`.